Where does the output limit go on a streamed request in the Claude API Rust SDK? It goes on the request params, before the stream is opened. The streaming pattern calls a method on the existing params with the number of tokens, binds the result to the name `params` again, and passes that value to `create_stream`. The method is `max_tokens()`, shown here with 64000.

```rust
// Set the limit, keeping the same variable name.
let params = params.max_tokens(64000);

// Stream with the updated params.
let mut stream = client.messages().create_stream(params).accumulate().await?;
```